The Code tab of Claude Desktop runs Claude Code on a member's own computer and counts as Claude Code (local mode). In a Claude Enterprise organization that has applied the HIPAA configuration, the Business Associate Agreement (BAA) with Anthropic covers it, so members can process protected health information there. It starts out off: an Owner has to turn on **Desktop** in **Organization settings > Claude Code** before members can use it.